Three ski resorts license the same snow-report writer, and each one buys its cloud services from a different vendor. The developer hard-coded one model string for Claude Haiku 4.5 and now needs the right spelling for every customer.

The dated model ID of Claude Haiku 4.5 is written differently on each platform, so a small lookup table in Python solves the problem:

```python
HAIKU_4_5_IDS = {
    "claude_api": "claude-haiku-4-5-20251001",
    "google_cloud_google_managed": "claude-haiku-4-5@20251001",
    "bedrock_runtime_base": "anthropic.claude-haiku-4-5-20251001-v1:0",
}
```

The Claude API joins the snapshot date with a hyphen. Claude Models on Google Cloud (Google managed) puts `@` before the date. Amazon Bedrock's `bedrock-runtime` endpoint adds `anthropic.` at the front and `-v1:0` at the end. That third entry is not yet callable: an inference profile prefix such as `global.` or `us.` has to be placed in front of it first.